A `pause_turn` stop reason from the Claude Messages API means the server-side sampling loop, which runs server tools such as web search, reached its iteration limit. The default limit is 10. The turn continues when the paused content is added to `messages` unchanged as an assistant message and the request is sent again with the same tools. Send back the container ID as well if the response includes a `container`. Requests that enable Resumable Messages (beta) continue with a resumption token instead. In Python, for web search with no container:

```python
if response.stop_reason == "pause_turn":
    messages.append({"role": "assistant", "content": response.content})
    response = client.messages.create(
        model="claude-opus-5-6",
        max_tokens=4096,
        messages=messages,
        tools=[{"type": "web_search_20250305", "name": "web_search"}],
    )
```